VistaPrint describes three ways it can help a business in its Claude marketplace plugin listing. The first is preparing for an event with signage and displays. The second is creating gifts and giveaways for employees and customers. The third is outfitting a team with custom apparel, and the listing gives branded t-shirts, polos, sweatshirts and jackets as examples.